**Getting chart text to follow the theme font in pptxgenjs**

Chart text in `pptxgenjs` is hard-coded as Arial, so it does not pick up a deck's theme fonts unaided. The fix in the pptx skill from `anthropics/skills` is to set the chart's `*FontFace` options to `"+mn-lt"` (theme body font), with `"+mj-lt"` standing for the heading font. Nowhere else should a font be named once the theme is set. The fonts themselves, `headFontFace` and `bodyFontFace`, are the only values `pres.theme` takes. They sit beside a `name` and the hex `colors` (`dk1`, `lt1`, `dk2`, `lt2`, `accent1` to `accent6`, `hlink`, `folHlink`) in the constant declared first, `THEME`.